Kofi, the Owner of a Claude Team organization at an architecture firm, hesitates before returning an uploaded drafting-checklist skill to an older build. He suspects the complaints about the newest build might be mistaken, and he fears that going back will throw the new work away.

Reverting in Claude's **Organization settings** deletes nothing. After Kofi picks **Revert to this version** on an earlier version of a plugin or skill his organization uploaded, every version stays in the **Version history** list, including the newer ones. Only the **Current** marker, which shows the version members get, moves. If the newer build proves fine, he returns to **Version history** from the item's row menu on the **Inventory** tab or **Plugins** page, opens the newer version's menu, and selects **Make this the current version**. Enterprise organizations work the same way.